**Worked example: a retailer with nightly inventory updates**

Consider a hypothetical retailer whose inventory system was built decades ago and whose point-of-sale system updates stock once a night. Anthropic's Code Modernization Playbook says many retailers still operate inventory systems of that age. The steps below apply its ideas to the case.

*Step 1: Identify the symptom.* When inventory changes only through nightly batch processes, the playbook says, buy-online-pickup-in-store becomes problematic. So does real-time inventory visibility, which could save customers an unnecessary trip for an out-of-stock item. Shoppers expect better because Amazon and other digital-native retailers have shaped their expectations of real-time visibility and channel integration.

*Step 2: Change the structure.* The playbook uses the term architecture transformation for the move from monolithic, on-prem structures to microservices and cloud-native patterns. After such a move, components scale and deploy independently. The retailer's team could revise a customer-facing feature, such as the pickup option, without endangering core transaction processing. Development teams could also work autonomously instead of carrying the coordination overhead that a monolith requires, which the playbook says accelerates delivery and reduces the risk of conflicting changes.

*Step 3: Control how changes ship.* Two practices from the playbook apply here. Infrastructure as Code (IaC) would give the retailer consistent environments from development through production. GitOps would make each change auditable and reversible, whether it touches code or infrastructure.